**Q: I moved from bash to zsh and I'm also setting up a Windows desktop. Can I reuse my old `~/.bashrc` line to store the Claude API key for `ant`?**

A: The line itself carries over to zsh, but the file changes. The `ant` CLI reads the key from `ANTHROPIC_API_KEY`, and each environment stores that variable its own way. In bash you had:

```bash
echo 'export ANTHROPIC_API_KEY=sk-ant-api03-...' >> ~/.bashrc
source ~/.bashrc
```

For zsh, target `~/.zshrc` in both commands:

```bash
echo 'export ANTHROPIC_API_KEY=sk-ant-api03-...' >> ~/.zshrc
source ~/.zshrc
```

Windows uses a different command altogether:

```powershell
setx ANTHROPIC_API_KEY "sk-ant-api03-..."
```

After `setx`, open a new terminal, because the change takes effect only there.